A Claude apps gateway is a bootstrap server for Claude Desktop on third-party (3P) that sets the connection keys in its response itself. Because of that, `inferenceCredentialKind` can't be added in the gateway's configuration. Earlier gateway versions send `inferenceGatewayAuthScheme: "sso"` in place of that key. If the app shows `no credential configured for provider "gateway"`, upgrade the gateway to the current Claude Code version and then quit and reopen Claude Desktop, or update Claude Desktop to a version that reads `inferenceGatewayAuthScheme: "sso"`.